LinkedIn Ads Optimizer – Automations.app carries the Verified developer tier in the Claude marketplace. In that marketplace, Verified plugins come from developers whose identity Anthropic has verified. The plugin, made by Automations.app to audit LinkedIn Ads in Campaign Manager, appears under three categories: Marketing, APIs and Finances.